**Once claude.ai says "Encryption key configured.", which Claude Enterprise data does my key protect?**

It protects data written from that point on. **Encryption key configured.** is the success message for the check that runs after you add a customer-managed encryption key (CMEK), such as a Google Cloud KMS key, on Claude Enterprise. Allow up to 30 seconds for that check, and click **Done** when the message appears.

The other possible result is **The encryption key couldn't be added.** In that case, find the cause and retry. A missing `anthropic-org-<ORGANIZATION_UUID>` label set to `true` on the key, with your Anthropic organization ID in lowercase, is one thing that makes verification fail.